**`disableNonessentialServices` and artifact libraries (Claude Desktop v2.37337.1, 3P)**

`disableNonessentialServices`, a setting for third-party (3P) deployments of Claude Desktop, was changed in v2.37337.1 on 2026-10-13. It stopped turning off three libraries used in artifacts: Chart.js, Grid.js, and Mermaid. Those libraries were now shipped with the app, so enabling the setting left them available in artifacts.